An SDR has time to write to only a handful of people at a target company and asks Claude, "Who are the top contacts?"

The account-research skill in the Common Room plugin answers with a second commonroom_list_objects call, this time on Contact, filtered with `companyWebsite` `eq` the company's domain. Results are sorted descending by a contact lead score, identified as `ls_*`, where the workspace has one. Claude checks the LeadScore list to pick it, because organization scores also appear there. In a workspace with no contact lead score, the sort uses `latest_activity` instead.

The limit is 5–10, and the call requests `title`, `leadScores`, `jobChangeDate`, `previousCompany` and `recentActivities`. The query returns only current employees, so people who have moved on won't appear in the SDR's list.